**I assumed `screenshotShareView()` in the Zoom Video SDK for Web hands back an image URL that I can drop straight into an `img` tag. Is that how it works?**

Not quite: it returns a blob, and you create the URL yourself. `await stream.screenshotShareView()` takes a screenshot of the active share, the screen currently being shared. To display the result, pass the blob to `URL.createObjectURL(blob)` and set the URL that comes back as the `src` of an `img` element.

```javascript
const blob = await stream.screenshotShareView();

const url = URL.createObjectURL(blob);
const img = document.createElement('img');
img.src = url;
document.body.appendChild(img);
```

In this code, `stream` is the media stream obtained from `client.getMediaStream()`, and the image is appended to the page body.